**We script all our infrastructure. Is the Claude Console the only way to connect a Kubernetes cluster for Workload Identity Federation, or can it be automated?**

Both routes exist. In the Claude Console, open the Workload identity page at `platform.claude.com/keys/workload-identity`, click **Connect workload**, and select the **Kubernetes** tile. The wizard then walks you through three steps: registering the federation issuer (your cluster's OIDC issuer), creating a service account, and creating a federation rule. It creates those resources for you.

For a scripted setup, send the same values to the Admin API instead of entering them in the wizard. Either way, put the resulting rule's `fdrl_...` ID into your pod's `ANTHROPIC_FEDERATION_RULE_ID` environment variable.